# Design note: one evaluation harness across several Claude generations

Our harness sends the same prompts to many models through the Claude API. A shared default configuration kept producing 400s, so settings now live in per-model profiles.

**No sampling defaults.** The base request carries no `temperature`, `top_p` or `top_k`. Claude Opus 5.6, Claude Sonnet 5.6, Claude Opus 5.5, Claude Opus 5, Fable 5/5.1/5.2, Opus 4.8 and Opus 4.7 return a 400 for these parameters. Claude Haiku 5.5 returns one for non-default values, which our Haiku 4.5 profile had carried forward, so they were removed there as well.

**Token budgets for older models only.** All the models above, Claude Haiku 5.5 included, reject `budget_tokens`. Their profiles use adaptive thinking, and the Claude Haiku 5.5 profile pairs it with an effort level:

```json
{
  "thinking": {"type": "adaptive"},
  "output_config": {"effort": "medium"}
}
```

Profiles for older models that still take a budget assert `budget_tokens` < `max_tokens`, because an equal or larger budget is a 400.

**The `disabled` value is not universal.** Opus 4.8 and Opus 4.7 accept `thinking: {type: "disabled"}`. Fable 5, 5.1 and 5.2 answer it with a 400, so for those runs the harness leaves the `thinking` parameter out altogether.

**Message order is validated on load.** A test case whose first message is `assistant` is refused before sending, since the API requires `user` first. Cases that end in assistant prefill (a partial reply supplied by the client) are rewritten for Claude Haiku 5.5, which rejects prefill with a 400. They now end on a user turn and use structured outputs for the answer format.